# How to pass `--agents` to Claude Code inline or from a file

The `--agents` flag gives the Claude Code CLI a set of subagent definitions as JSON. It takes either an inline JSON object or, in one mode only, a path to a JSON file.

**1. Pick the form that your mode allows.** Interactive sessions take inline JSON. Non-interactive runs with `--print` (`-p`) can use a file path in place of the inline object:

```bash
claude -p "<task>" --agents ./agents.json
```

The file form requires v2.1.281 or later. Earlier versions accepted only inline JSON and treated a path as invalid JSON.

**2. Don't use a path interactively.** When Claude Code reads the value as a file path in an interactive session, it refuses:

```text
Error: --agents takes a JSON object, or a file path only with --print (-p)
```

Either add `-p`, or pass the definitions as inline JSON.

**3. Quote inline JSON carefully.** Claude Code reads a value as a path when it doesn't begin with `{` and isn't valid JSON. If your shell mangles the inline object, you can get a file error for a value that was never meant as a file:

```text
Error: --agents file not found: <path>
```

The same message appears when you did mean a file and nothing exists at that path. Check the quoting in the first case and the path in the second, then run the command again.

**4. Know what is checked when you reopen a session.** With `--resume` or `--continue`, an inline JSON value isn't checked and the session starts. A value read from a file is checked on every launch, so a faulty file still stops a resumed run.